Roughly 200 lines is the ceiling to aim below when writing project instructions for Claude Code. The reason is that the whole text occupies context on each request, so a low-value line takes up space again and again. Keeping the content brief and packed with useful signal makes that space count. The guideline applies to `CLAUDE.md`, the markdown file that Claude Code reads automatically when a session starts.